**Messages, thinking, caching and the rest of the portable Claude core**

Messages, streaming and tool use are generally available on the Claude API, Claude Platform on AWS, Amazon Bedrock, Vertex AI and Microsoft Foundry. So are PDF input, adaptive thinking and effort, extended thinking, 5-minute and 1-hour prompt caching, citations, search results content blocks, 1M context windows, token counting, and the bash, text editor and memory tools. Bedrock serves Claude Fable 5.2, Claude Mythos 5.2, Claude Opus 5.6 and Claude Sonnet 5.6 on `bedrock-runtime` only, so that endpoint's limits apply to them. Token counting there is unconfirmed for Fable 5.2 and Mythos 5.2.